Amazon Bedrock and Claude Models on Google Cloud (Google managed) are platforms where Claude structured outputs requests are more likely to hit schema compilation errors, even with a single JSON output schema. The same holds for an organization with HIPAA readiness enabled and for a workspace with a customer-managed encryption key. These are the 429 and 529 errors returned before Claude runs. Requests in any of these groups should be sent more slowly. Some rules differ on Claude 5.5 and earlier models.